Two tickets reach a university help desk on the same morning, both from lab staff who use Claude Code through Google Cloud's Agent Platform (formerly Vertex AI). One person can't find a way to sign out from inside Claude Code. The other keeps hitting rate limits and asks whom to contact.

Both answers lead to Google Cloud. The `/logout` command isn't available when Claude Code uses Agent Platform, because Google Cloud credentials handle authentication there. Its absence is expected and doesn't indicate a faulty installation.

For the second ticket, the way to get higher rate limits on Agent Platform is to contact Google Cloud support, so the technician directs the request there.